The error code `max_uses_exceeded` means that Claude called the web fetch tool directly more often than the tool's `max_uses` parameter allows in a turn. The Claude Messages API delivers it inside the `web_fetch_tool_result` for that call. Fetches that Claude issues from code execution, the environment on which dynamic filtering runs in `web_fetch_20260209` and later, are reported another way: when they exceed the allowed number, the code execution run itself ends with an error.